**Can an off-the-shelf tlog client compute proofs for the Access Transparency log, or am I tied to Anthropic's proof endpoints?**

You can compute them yourself. The transparency log (beta) follows C2SP tlog-tiles, an open specification that serves a log as signed checkpoints plus static tiles of hashes and entries. Those hash tiles are the primary interface, while the proof endpoints exist for convenience. A tlog-tiles client with support for ECDSA note keys can derive both inclusion and consistency proofs from the tiles.

Because the log is read through the Compliance API, a generic client needs a thin wrapper that adds the `x-api-key` and `anthropic-version` headers. If you use a parent-organization key, the wrapper must also send the `organization_id` parameter.